**One of our teams is on Claude Platform on AWS and another on Claude Models on Google Cloud (Anthropic managed). Does `ant auth login` cover both for Managed Agents setup?**

Neither team uses `ant auth login`. On Claude Platform on AWS, set two environment variables in its place, `AWS_REGION` and `ANTHROPIC_AWS_WORKSPACE_ID`, before using the `ant` CLI to apply Claude Managed Agents files.

Claude Models on Google Cloud (Anthropic managed) is handled differently. That team needs the latest `ant` and follows the platform's own `ant` CLI setup steps in place of the login command.

Check the installed version with `ant --version`. File-based setup with `ant apply` needs 2.18.0 or later, and the Google Cloud team should go beyond that minimum to the latest release.